An on-call engineer for a research assistant keeps getting paged about lost reasoning, and some of the alerts turn out not to be code defects. She wants to sort them automatically.

With the Claude API beta header `thinking-binding-controls-2026-08-01`, each entry in the response's `input_transformations` array carries a `reason` explaining why a replayed `thinking` block failed a preserved-thinking check:

- `prefix_binding_mismatch` means that the conversation history changed, so something edited content already sent.
- `model_binding_mismatch` means that the conversation switched to a model that cannot read the block. This is not a bug in the application's code.
- `organization_binding_mismatch` means that a Claude Fable 5.2, Claude Mythos 5.2, Opus 5.6, Sonnet 5.5+ or Claude Haiku 5.5 block was sent by another account.

She can route the first reason to whoever owns request building and track the other two separately.